Telling one federation rule from another, and seeing whose tokens it trusts, takes five read-only fields. The rule's own tagged ID is in `id`, the admin-chosen slug is in `name`, and any free-text note, which is optional, is in `description`. For the trusted party, the issuer's tagged ID sits in `issuer_id` and its display name, captured when the data is read, sits in `issuer_name`. These fields appear on every item that the Anthropic Terraform provider's `anthropic_federation_rules` data source returns.